Joining through a Zoom SDK and calling the Zoom REST API use different credentials. An SDK join flow needs an SDK JWT (JSON Web Token) or signature and, for some cases, additional product-specific tokens. A REST call generally needs an OAuth access token, and the endpoint determines whether that token is Server-to-Server or user-based. This distinction is given as a rule of thumb in the Token and Scope Troubleshooting guide of the partner-built Zoom plugin for Claude.